**Worked example: a Team plan organization tailors Claude's Microsoft 365 connector**

A design studio on the Claude Team plan wants Claude to summarize mail in work accounts but leave sending and tidying to people. It would also like Claude to search OneDrive and skip SharePoint.

**Approval.** The studio's Owner goes to Organization settings > Connectors > Browse connectors and adds "Microsoft 365." Members still can't connect, because Team and Enterprise plans need a second approval. A Microsoft Entra Global Administrator then authenticates individually and grants consent for the whole organization.

**Email.** In Entra, the administrator revokes three permissions:

```text
Mail.Send
Mail.ReadWrite
MailboxSettings.ReadWrite
```

Claude can no longer send or forward email, work with drafts, or move or label messages. Changes to categories, inbox rules and automatic replies are blocked as well. `Mail.Read` is not part of this set, so it stays in the grant.

**Files.** The second wish can't be met. OneDrive files and SharePoint files have no separate settings in the connector, and file search needs one of the permissions that cover both services: `Files.Read.All`, `Files.ReadWrite.All` or `Sites.Read.All`. The studio has to choose between searching both and searching neither, and it keeps both.

**A leftover.** During a trial, one designer finds that Claude can still send mail for him. A tenant-wide change applies to everyone except people who were granted permissions individually, and he is one of them. His grant appears on the app's User consent tab. The administrator removes it with PowerShell; Microsoft Graph is the other way to do it.